**single-agent-loop-kit since the 2026-10-08 run**

Anthropic's `anthropics/single-agent-loop-kit` has changed since its support-desk example run, which used the kit as it stood on 2026-10-08. The eval runner now also writes a `run.json` beside the results, and `compare.py` prints more. Of `fold-returns.diff`, the code change for the returns fold, the app part still applies to the current example. Its test hunk no longer does, because `tests/test_kit.py` has moved on.